**What must accompany a delayed result in the history**

A delayed tool output never stands alone in a Claude API conversation. If `messages` still holds a later result of a finished call, for instance the final test report for `toolu_01`, then the `toolu_01` call and its first result have to be there too. For work still under way the rule is stricter: neither the call nor any result may be removed. These are the history requirements for async tool calls, which are calls first answered with `"status": "running"`.